`claude plugin validate` lists what a Claude Code mod does without running it. A mod is a plugin whose event handlers, called hooks, run inside Claude Code. Get the plugin's files first, for example by cloning its repository, then run the command in your shell on the plugin's directory:

```bash
claude plugin validate ./some-mod
```

In the output, the `hooks:` line lists the events the mod handles. The `calls:` line lists what the mod asks Claude Code to do, such as read a file or make a network request.